An orchestra's personnel tool moves library staff onto group-based permissions in Claude Enterprise (claude.ai). The call worked last season. After the IT team handed role control to the identity provider, the same Python code fails with 400:

```python
import anthropic

client = anthropic.Anthropic()

user = client.organization.users.update("user_01AbCdEfGhIjKlMnOpQrSt", role="managed")
print(f"role: {user.role}")
```

The code is correct, but the organization's setup now blocks it. When an identity provider manages roles through advanced SSO or advanced SCIM provisioning, Admin API role updates return 400.

Where no identity provider controls roles, the update accepts two values. `user` is a standard member, and `managed` is a member whose permissions come from the custom roles attached to their groups. The key needs `write:members`, plus `write:rbac_groups` for `managed`. Members with an administrative role (`owner`, `membership_admin` or `primary_owner`) can't be changed this way.